Cloud Storage signed URLs aren't authorized by their signature on the hosts in a Google Cloud connection's **Allowed hosts** in Claude Tag's federated agent access (current behavior, may change). Agent Proxy, which applies the connection's credential to covered requests, adds the connection's token to the request for the signed URL. Google then checks the identity's access instead of the URL's signature. To make the request work, give the identity access to the object.